**Anatomy of a two-way Claude Code channel**

A channel is an MCP server that pushes outside events into a Claude Code session. Claude Code spawns it as a subprocess and talks to it over stdio. Channels are in research preview, and Team and Enterprise organizations must explicitly enable them.

The example TypeScript server `webhook.ts` joins three extensions in one file: a reply tool that lets Claude send messages back, sender gating that rejects unknown senders, and permission relay that forwards tool approval prompts to a remote person. The file is not a complete project. It also needs the project setup and the `.mcp.json` entry used for the basic webhook receiver.

The constructor, from `@modelcontextprotocol/sdk`, declares what the server does:

```ts
const mcp = new Server(
  { name: 'webhook', version: '0.0.1' },
  {
    capabilities: {
      experimental: {
        'claude/channel': {},
        'claude/channel/permission': {},  // opt in to permission relay
      },
      tools: {},
    },
    instructions:
      'Messages arrive as <channel source="webhook" chat_id="...">. ' +
      'Reply with the reply tool, passing the chat_id from the tag.',
  },
)

// register handlers here, then connect
await mcp.connect(new StdioServerTransport())
```

The `instructions` text gives Claude two things: the shape of the tag that wraps an incoming message, and the rule to answer through the reply tool with that tag's `chat_id`. Declare `claude/channel/permission` only if the channel authenticates senders, since anyone who can reply through it can approve or deny tool use.

Facing outward, the server's HTTP listener has two paths so that curl can exercise both directions. `POST /` accepts inbound messages. `GET /events` keeps a server-sent events (SSE) stream open and writes each outbound message, whether one of Claude's replies or a permission prompt, as `data:` lines.